**Spending fewer tokens on the same Claude model**

There are two ways to make a Claude API task cheaper at the model level. Replacing the model string changes the price per token but also moves the intelligence ceiling. The other way keeps the baseline model running and has it spend fewer thinking and tool-use tokens, which reduces output tokens and the number of turns and leaves capability intact. Begin with this second approach. It is controlled by the `effort` parameter, available on models that accept it (Haiku 4.5 is one that does not).